New activity types can ship in the Claude Compliance API Activity Feed after an integration is written. To keep running when that happens, code should let an unfamiliar activity `type` or an unfamiliar `actor.type` pass through rather than rejecting the record, and should skip over any field it was not built to read. Handlers written this way are called forward-compatible.